For crawling the web, one connector in the Claude marketplace lists a group of four tools whose names end in run, status, list and terminate:

- `nimble_crawl_run`
- `nimble_crawl_status`
- `nimble_crawl_list`
- `nimble_crawl_terminate`

The connector that supplies them is Nimble, which is listed on claude.com as real-time web search and extraction for AI agents.